Turning off automatic retries for Claude API requests, or raising their number above the default of 2, takes one setting in the Anthropic Python SDK. It works at two levels: on the client, or for one request through `with_options()`. The setting is `max_retries`, and writing `max_retries=0` switches retrying off.

```python
import anthropic

client = anthropic.Anthropic(max_retries=5)

# No retries for this one call
client.with_options(max_retries=0).messages.create(
    model="claude-opus-5-6",
    max_tokens=1024,
    messages=[{"role": "user", "content": "Hello"}],
)
```